**Signing in to Kemory without an API key**

A user of the Kemory Plugin, which brings persistent cross-session memory to Claude, can sign in to Kemory through a web browser. Doing so involves neither installing a command-line tool (CLI) nor pasting in an API key, as the plugin's Claude marketplace listing puts it. The command that starts this browser sign-in is `/login`.

```
/login
```